**Log search first, tool call second**

To confirm that an MCP tunnel in Claude Enterprise works once its outbound traffic is set to go through your network's forward proxy, begin by reading and finish by testing. Reading means filtering the tunnel client's log for `relay authenticated`, which shows that Anthropic accepted the connect token, and for `at capacity`, which a passing result lacks. Testing means trying the tunnel with a tool call. Together the log search and the tool call make up the Verify step of the forward proxy setup.